A device management specialist at a newspaper has set **Omit resource parameter** to **On** for a managed MCP server, which stops Claude Desktop from sending the OAuth `resource` parameter. Before telling reporters, he wants proof that a laptop has picked up the change.

On a device where the server isn't connected yet, he opens **Plugins** in Claude Desktop and clicks **Add** next to the server under **From your organization**. When sign-in opens in the system browser, he finds the `opening authorize URL` line of `main.log` in the logs directory. It should record:

```
resourceParameter: 'not sent: oauth.omitResource is true for this server'
```

Another value, or no `resourceParameter` at all, means the device isn't applying the setting. In that case he restarts Claude Desktop so it picks up the configuration update, and checks its version against the release that the configuration changelog lists for `omitResource`.